**List Plugins (Claude API)**

List Plugins is an organization endpoint of the Claude API that returns the Plugins created under the organization. Results come back newest first. The listing draws on two kinds of plugin marketplace, the places where Plugins live: the marketplaces that the organization itself owns, and the personal marketplaces that belong to individual members.

```
GET /v1/organizations/plugins
```